**The Cypress Plugin for Claude: What It Is and What It Contains**

Cypress is a plugin listed in the Claude marketplace on claude.com, where an "Add to Claude" link accompanies it. The listing sums up its purpose in two sentences: "Create, update, and fix Cypress tests. Connect to Cypress Cloud to see test results and use data to manage your test suite." The plugin therefore covers two kinds of work. One is work on the tests themselves, and the other is work with the test results that Cypress Cloud holds.

Two types of component make up the plugin. The first is a single connector, named Cypress Cloud, which connects to mcp.cypress.io. The second is a set of skills. Each skill has a name and a description that says what it does and, in most cases, which kinds of user request it is meant for.

Six skills are bundled:

1. cypress-author
2. cypress-cloud-cli
3. cypress-cloud-mcp
4. cypress-docs
5. cypress-explain
6. cypress-tap

Every name begins with the prefix `cypress-`. Two of the six, cypress-cloud-cli and cypress-cloud-mcp, carry "cloud" in their names and deal with Cypress Cloud data, which matches the second sentence of the listing's summary. The first sentence, about creating, updating and fixing tests, is repeated almost word for word in the description of cypress-author. The remaining three skills are cypress-docs, cypress-explain and cypress-tap.

Adding the Cypress plugin to Claude thus brings seven listed items in total: the connector to mcp.cypress.io and the six skills.